The bookkeeper for a growing retailer has a jumble of accounts for things the business owns and needs to sort them into a sensible order. The balance sheet reference format in the financial-statements skill, from the finance plugin in Anthropic's knowledge-work-plugins repository, supplies the layout:

```
Current Assets
  Cash and cash equivalents
  Short-term investments
  Accounts receivable, net
  Inventory
  Prepaid expenses and other current assets
Total Current Assets

Non-Current Assets
  Property and equipment, net
  Operating lease right-of-use assets
  Goodwill
  Intangible assets, net
  Long-term investments
  Other non-current assets
Total Non-Current Assets
```

The skill's GAAP notes explain the split and the order. Current means expected to be realized, consumed or settled within 12 months, or the operating cycle if longer, and standard US practice lists the most liquid assets first. Receivables appear net of the allowance for credit losses, and property and equipment net of accumulated depreciation.